**Letting Claude apps gateway reach Bedrock with its IAM role**

When you want Claude apps gateway to call Amazon Bedrock as the IAM role attached to its compute, have it use the AWS default credential chain. On ECS the chain picks up the task role; on EKS it picks up the role bound through IAM Roles for Service Accounts (IRSA). You select this in `gateway.yaml`, in the Bedrock item under `upstreams`:

```yaml
upstreams:
  - provider: bedrock
    region: us-east-1
    auth: {}
```

The region should match the one in your IAM policy, and the empty object, `auth: {}`, is what selects the default chain.